"Manage your Letsbot conversations and get smart reports" is the tagline of a connector listed in the Claude marketplace for people who run their business messaging on WhatsApp. The connector links Claude to a WhatsApp Business management platform, and that platform is LetsBot. Its marketplace page sits at claude.com/marketplace/plugins/letsbot.